**Q: Our team built a plugin. What's the way to get it to staff who use Claude Desktop?**

An administrator can deliver it centrally. Claude for Government has a **Plugins** setting on the admin portal's **Config** page, in the **Integrations** category, where you upload plugin packages and deliver them to members in Claude Desktop. The default is none, so no plugins arrive through this route until you upload one. The setting applies to Claude Desktop only. If your plugin contains a connector, check **Member-added connectors** too, since in Claude Desktop that setting decides whether a plugin's connector can connect.